Safety classifiers run on the Mythos-class model that Anthropic opened to all customers, and that model is Claude Fable 5, with the model ID `claude-fable-5`. Anthropic stated this in the announcement that introduced Claude Fable 5 alongside Claude Mythos 5. Claude Mythos 5 is the same underlying model with safeguards lifted in specific areas, and it goes to Project Glasswing participants.